**Thinking-block prefix binding on Claude Sonnet 5.5**

Prefix binding ties each thinking block from Claude Sonnet 5.5 to the conversation prefix that produced it. The prefix has three parts: the system prompt, the `tools` array and all earlier messages. Change any of them and replay the block, and it stops matching its conversation. For that reason, earlier turns must stay unedited in Claude API requests that carry thinking blocks forward. A mismatch returns a 400 error by default for accounts created on or after August 31, 2026, while older accounts have to opt in to enforcement through a beta header.